The sandbox startup warning was added in version 0.3.341 of the Claude Agent SDK for TypeScript. It appears on Linux or WSL when the sandbox is turned on but can't start. Its form depends on the output format: with `stream-json` output it arrives as a message in the conversation, and with any other output it is written as a line on stderr.